IDE autocomplete shows what a Java builder can express, which is more than a batched Claude request may contain. `.maxTokens(...)` is a case in point: the Anthropic Java SDK offers it on `BatchCreateParams.Request.Params.builder()`, yet passing zero produces `max_tokens: 0`, a setting that batches don't allow. The same ban covers `stream`, `speed` and `fallbacks`, whether or not a matching builder method exists. These four exclusions are rules of the Message Batches API, the Claude API's asynchronous processor for Messages API requests.

```java
BatchCreateParams.Request.Params.builder()
    .model("claude-opus-5-6")
    .maxTokens(16000L) // zero is not allowed in a batch
    .addUserMessage("Classify this review")
    .build();
```